**Q: Claude Platform on AWS with Claude Desktop on 3P: the `oidc` and `portal.sso` hosts are allowed, yet the sign-in page won't load in the browser. Anything else to open?**

Yes, the browser has its own destinations. For IAM Identity Center sign-in with Claude Platform on AWS in Claude Desktop on third-party (3P), allowing `oidc.<sso-region>.amazonaws.com` and `portal.sso.<sso-region>.amazonaws.com` covers only part of the flow. The browser also needs to reach:

* Your AWS access portal, such as `*.awsapps.com`
* Your external identity provider, if IAM Identity Center uses one

Ask whoever runs IAM Identity Center for the portal address and whether an external identity provider is involved, then have those hosts allowed on the perimeter firewall.